Error wrapping is one of three jobs that the SDK tool runner for the Claude API handles internally, along with result formatting and conversation management. A tool function passed to the runner can therefore raise an exception and leave the reporting to the SDK. This Python tool, meant for `client.beta.messages.tool_runner()` in the beta namespace, has no `try`/`except`:

```python
import json

from anthropic import beta_tool


@beta_tool
def create_calendar_event(
    title: str,
    start: str,
    end: str,
    attendees: list[str] | None = None,
) -> str:
    """Create a calendar event with attendees.

    Args:
        title: Event title.
        start: Start time in ISO 8601 format.
        end: End time in ISO 8601 format.
        attendees: Email addresses to invite.
    """
    if attendees and len(attendees) > 10:
        raise ValueError("Too many attendees (max 10)")
    return json.dumps({"event_id": "evt_123", "status": "created", "title": title})
```